Claude Sonnet 5.5 (`claude-sonnet-5-5`) refuses four request settings with a 400 error. Three are sampling parameters: `temperature`, `top_p` and `top_k`. Setting any one of them is enough to make the request fail. The fourth is the thinking type `"disabled"`. A valid request to this legacy Sonnet model therefore leaves all three sampling parameters unset and never uses `"disabled"` as its thinking type.